A user who wants a community legal skill to go quiet for a while does not have to remove it. The same holds for someone who needs a skill's hooks to stop firing but wants to keep its config, or who wants a previously disabled skill turned back on. In Anthropic's claude-for-legal repository on GitHub, the legal-builder-hub plugin covers all three cases with one skill, which works on community skills installed through the hub and deletes none of their files. That skill is named `disable` and is invoked as follows:

```
/disable [skill name]
```